`<vN>/traces/<case_id>_rep<k>.json` is the path pattern for trace files in eval hill-climbing of a Claude-powered app. It identifies the variant directory, the case and the rep, which is one of the repeated runs of that case. Whenever the analyzer subagent cites a trace as evidence for a proposed change, it appends this path and quotes the relevant lines verbatim, which lets the user check the evidence.